**Raw body bytes in Inference hooks signature verification**

The raw body bytes are the request body exactly as your AI security server received it, and they are what the HMAC must cover. That server is the HTTPS service that Anthropic calls for Inference hooks verdicts in Claude Enterprise organizations. Hashing a body that was parsed as JSON or re-encoded is one of the two details behind most verification bugs. Compute the HMAC before any such step. In Python, `body` is the untouched bytes, and the other two variables hold the `webhook-id` and `webhook-timestamp` headers:

```python
payload = f"{message_id}.{timestamp}.".encode() + body
```